**Which Zoom plugin skill has the trigger "wkwebview zva"?**

Five phrases about Zoom Virtual Agent work on iOS serve as triggers for the same skill: "virtual agent ios", "wkwebview zva", "support_handoff ios", "zoomCampaignSdk:ready ios" and "wkusercontentcontroller". That skill also carries a flag saying that it is not user-invocable:

```yaml
user-invocable: false
```

Both the flag and the trigger list belong to `virtual-agent/ios`, the skill for WKWebView-based Zoom Virtual Agent integration in the partner-built Zoom plugin for Claude, which is hosted in Anthropic's knowledge-work-plugins GitHub repository.